The Layers API is the part of the Zoom Apps SDK (`@zoom/appssdk`) that handles immersive and camera mode rendering for web apps running inside the Zoom client. It has two modes. Immersive mode produces custom video layouts, and camera mode produces virtual camera overlays. The `zoom-apps-sdk` skill in the partner-built Zoom plugin links a Layers API reference and a separate example for each of the two modes.